Tomás teaches evening coding classes and keeps a small PHP demo that lets students switch between Claude models. His copy of the library dates from late September 2026, and he wants to know how far to upgrade so that three newer models are covered.

The answer depends on the model. The Anthropic PHP SDK added `claude-haiku-5-5` in version 0.56.0, released on 2026-10-07. That release also brought typed tool calls for the computer and browser toolsets, which matters if his students experiment with those tools. The other two models, `claude-fable-5-2` and `claude-mythos-5-2`, were added in version 1.7.0 on 2026-11-09.

For `claude-haiku-5-5` alone, 0.56.0 is enough. To have all three in the SDK, Tomás needs 1.7.0 or later, and that path crosses 1.0.0, whose support for API version 2026-10-21 was marked as a breaking change.